**Tracing some groups and excluding others**

To trace one identity provider group through the Claude apps gateway and keep another from sending traces, treat the two managed policies differently. The traced group's policy gets `1` in its `env` block. Leaving the other policy silent is not a guarantee: it picks up whatever the catch-all `match: {}` policy specifies, and a developer could still set the variable on their own machine. An explicit `0` in that group's policy closes both routes. The variable that takes these values is `CLAUDE_CODE_ENHANCED_TELEMETRY_BETA`.